**Reviewing a colleague's Agent Skill: what am I judging it against?**

*I've been asked to sign off on a Skill for Claude before the team adopts it. It reads thoroughly, but nobody has tried it on actual work yet. Is thoroughness enough?*

No. An Agent Skill is a `SKILL.md` file, plus any additional files, that gives Claude instructions for a task. Three qualities mark a good one: it is concise, it is well-structured, and it has been tested with real usage. Your colleague's Skill is missing the third, and thoroughness can work against the first if it means extra words. All three qualities serve two goals: Claude has to be able to discover the Skill, and then use it effectively. Ask for a run on real requests before approving it.